A `file_id` from the Claude Files API can be reused across Messages API requests, so a document is uploaded only once. The Python pattern is to upload, loop over questions with a `document` block that names the ID, and delete the file at the end. It needs SDK 0.124.0 or later and no beta header. The Files API is not available on Amazon Bedrock or Google Vertex AI.

```python
import anthropic

client = anthropic.Anthropic()

uploaded = client.files.upload(
    file=("contract.pdf", open("contract.pdf", "rb"), "application/pdf"),
)

for question in ["What is the termination clause?", "Summarize the payment schedule."]:
    response = client.messages.create(
        model="claude-opus-5-6",
        max_tokens=16000,
        messages=[{
            "role": "user",
            "content": [
                {"type": "text", "text": question},
                {"type": "document", "source": {"type": "file", "file_id": uploaded.id}},
            ],
        }],
    )

client.files.delete(uploaded.id)
```